A deck can open in python-pptx, render in LibreOffice and satisfy the XSD schema yet still be rejected by PowerPoint because of its chart XML. Anthropic's `pptx` skill in anthropics/skills attributes such XML to `pptxgenjs`, the library its new decks are scripted with. The remedy is to run the checker, follow the fix named in each failure, change the generating script and build again.

```bash
python scripts/office/validate.py output.pptx
```